**Q: Can I set the advisor's token cap to 500? Also, is there an upper bound?**

No on 500: the minimum for `max_tokens` on the advisor tool definition is 1024. This applies to the Claude Messages API advisor tool (type `advisor_20260301`, beta), where the field limits what the advisor model writes per call.

An upper bound exists too. A value above the advisor model's own output cap returns a 400 error, so an enormous number does not work as "unlimited." The lowest valid setting in Python looks like this:

```python
tools = [
    {
        "type": "advisor_20260301",
        "name": "advisor",
        "model": "claude-opus-5-6",
        "max_tokens": 1024,
    }
]
```

Bear in mind that 1024 truncated around 10 percent of calls in Anthropic's testing on a hard reasoning benchmark.